The first Argo CD sync went green at a municipal recycling contractor. Claude's connector to the truck-routing service is up, with certificates from the team's own authority, and the developer considers the job finished.

One step remains for a Claude Enterprise MCP tunnel stack that uses your own CA. Add this to the chart values and sync again:

```yaml
setup:
  skip: true
```

Without it, every full sync runs the setup component, which stores the stack's certificates. That component can't check your CA or domain against the tunnel. If someone later changes the CA's Secret or `tunnel.domain`, the next run can give running pods a certificate that the tunnel doesn't trust.

The value goes back to `false` for a single full sync only for a new CA, a new cluster, a lost setup-created Secret, or a new tunnel ID or domain.